Before letting her team rely on an automated volatility report, a head of trading wants to know what happens between the request and the finished output, and in what order.

In the LSEG Financial Analytics Plugin, published in Anthropic's anthropics/financial-services repository, the `/analyze-option-vol` command follows six steps:

1. Gather input: the underlying, plus optional strike, expiry and call or put.
2. Generate the volatility surface with `equity_vol_surface` or `fx_vol_surface`.
3. Discover option templates with `option_template_list`.
4. Price the option with `option_value`.
5. Compute realized volatility from `tscc_historical_pricing_summaries` data.
6. Synthesize the report.

The four middle steps each call an LSEG tool, so she can trace the surface, the option price and the realized figures back to a named call. The last step combines those results into tables, a vol regime assessment and strategy recommendations.